Where does the floor plan come from? A property firm's platform engineer asked this while reviewing an agent that receives a drawing at the start of each session. He couldn't tell whether the drawing was embedded, uploaded earlier or pulled from the web.

The Anthropic Terraform provider's `anthropic_beta_deployment` data source answers it. A deployment binds an agent to what it needs to run autonomously, including the initial events sent to each new session. For an image in an initial user message, `initial_events.user_message.content.image.source` has three kinds of origin:

- `base64` carries `data` (the encoded image) and `media_type` (its MIME type).
- `file` carries `file_id`, the ID of a previously uploaded file.
- `url` carries `url`, the URL of the image to fetch.

All of these attributes are read-only. He looks the deployment up by `deployment_id` and inspects the image block's `source` attribute to see which kind holds the floor plan.